**Same extension, different screens**

While training two new hires, Gaspard notices that their Claude chat panels and sessions lists look different from his, so his screenshots don't match what they see.

The Claude Code VS Code extension has two designs, switched by the **New Look** setting, `claudeCode.newLook`. Its default varies by install: it is on if the extension was first installed at v2.1.339 or later in an up-to-date VS Code desktop app. Typing `/` in the prompt box and seeing **Turn off new look** means that window has it on.

With extension v2.1.333 or later, Gaspard searches VS Code's settings for `claudeCode.newLook`, selects the **User** tab, and checks the box (before v2.1.335 it is a dropdown with **On** and **Off**). The change requires a window reload, so he runs **Developer: Reload Window** in each open window. If the design doesn't change, he updates VS Code and the extension, then reloads again.